"OIDC token" keeps showing up in the AWS setup for a weather-alert service, and the developer has always ignored it. Now she wants the service to prove what it is to the Claude API without holding a stored secret, and she assumes she must build that proof herself.

Her platform already supplies it. Workload Identity Federation (WIF) on Claude Platform depends on an identity provider: a service that gives a workload a signed token stating what the workload is. Many platforms call these OIDC tokens. GitHub Actions, AWS, Google Cloud, and Kubernetes all issue them.

An organization admin sets up WIF in the Claude Console, so she takes the request to an admin and names AWS as the provider. Her service then calls Claude with short-lived tokens as a service account, scoped to one workspace. A host that issues no such token needs a Developer API key.